**Did the hook keep what was already there?**

Grace's Claude Code mod adds a small element to part of the interface. A bug once made it replace the existing content instead of adding to it, and she wants a test that catches that.

A `ui.render` hook calls `next(e)` to pass the event on, and it can include or drop what comes back. The handle returned by `$.ui.mount` has `keepsBeneath()` for this question. In a test with no `ui.render` stub, it resolves to `true` when the drawing includes what `next(e)` returned and to `false` when the hook left it out. It requires Claude Code v2.1.321 or later.

```typescript
// ui is the handle returned by await $.ui.mount(...)
expect(await ui.keepsBeneath()).toBe(true)
```

A stub is a handler that answers in Claude Code's place. If Grace's test registers a `ui.render` stub, she uses `find` instead and looks for what the stub drew.